# How to stop private suggestions from Claude Tag

A private suggestion is a card that Claude Tag (Claude in Slack) posts in a thread for one person's eyes, labeled "From Claude, only you can see this". You can pause these cards for yourself or end them for a channel.

## Pause them for yourself

1. Open the **⋯** menu on any suggestion.
2. Select **Mute for a week**.
3. The channel's Configure page opens and mutes suggestions for you for 7 days.

The mute is personal, so other people keep getting their suggestions. It covers every channel of your organization, not only the one where you set it.

A suggestion in a channel that has no Configure page comes without the **⋯** menu. Set the mute from a suggestion in another channel, and it covers this channel as well.

To resume before the 7 days are up, open any channel's Configure page and select **Unmute** in the "Suggestions muted for you" bar.

## End them for everyone in a channel

Under the channel's **How Claude participates** setting, which controls when Claude replies there, select **Only when @-mentioned**. Claude then sends no suggestions in that channel. The setting can be changed in three places:

* In Slack, by asking Claude in the channel.
* On the channel's Configure page, which opens from the **Configure** link in the footer of any Claude reply in the channel.
* In Claude Tag admin settings (https://claude.ai/admin-settings/claude-tag), by an Owner or a Claude Tag admin.

Claude may decline the request in Slack because an Owner or a Claude Tag admin has locked the channel's settings. In that case, ask one of them to make the change in Claude Tag admin settings.